**Two fields to remove before resending a refused request**

Redeeming fallback credit leaves limited room for edits: the Claude API has rules on which fields must match the refused request, and changes have to stay within them. One removal goes with every retry that carries a credit token, and that is the `fallbacks` field. A second removal depends on fast mode. If you don't have fast mode on the model that receives the retry, take out `speed: "fast"`.